# Field reference: matching browser use calls to their results

Two message shapes carry a browser use exchange on the Claude Messages API. Claude sends `tool_use` blocks in a response whose `stop_reason` is `"tool_use"`, and your application answers with `tool_result` blocks in the `user` message of its next request.

| Claude's `tool_use` block | Your `tool_result` block |
|---|---|
| `id` identifies the call | `tool_use_id` repeats that value |
| `toolset_name` is `"browser"` | `toolset_name` echoes `"browser"` |
| `name` is the member tool, such as `navigate` | `content` holds the outcome |

A member tool is one action in the browser toolset. A single response may contain several blocks, and each needs its own result.

**Answering `navigate`.** The result describes the loaded tab in a `browser_state` block, which may accompany a text block:

```json
{
  "type": "tool_result",
  "tool_use_id": "toolu_01NRLabsLyVHZPKxbKvkfSMn",
  "toolset_name": "browser",
  "content": [
    { "type": "text", "text": "Navigated to https://example.com/docs" },
    {
      "type": "browser_state",
      "tabs": [
        {
          "tab_id": "tab-1",
          "title": "Documentation",
          "url": "https://example.com/docs",
          "active": true
        }
      ]
    }
  ]
}
```

**Answering `read_page`.** For a call with input `{"filter": "interactive"}`, the content is text that gives each element a reference:

```text
link "Documentation" [ref_1]
link "Getting started" [ref_2]
textbox "Search docs" [ref_3]
button "Search" [ref_4]
link "Pricing" [ref_5]
```

Those bracketed labels become targets for later turns. To open the getting-started page, Claude can click `ref_2` without taking a screenshot to locate the link.